**Keep a running list of tool calls for the whole turn**

One list per turn, extended with the complete `tool_use` blocks of each response as it arrives, gives a Claude API application everything it needs when the turn finally stops for tools. A list built from the last response alone can come up empty, since that response may report `stop_reason` `tool_use` while holding no such block. Everything on the per-turn list gets run except skipped calls. The rule applies to client tools on requests that enable the Resumable Messages beta (`resumption-2026-10-08`).